**`oidc.groups_jsonpath` (Claude apps gateway)**

`groups_jsonpath` is an optional `oidc` field in `gateway.yaml` that makes the Claude apps gateway read a user's groups from a list of objects in the token. It is used in place of `groups_claim`, the field that names a claim by flat key or JSON Pointer. Every gateway replica must run v2.1.331 or later, because an older gateway fails to boot when the key is present. In the example, replace the field names and `<id>` with your identity provider's.

```yaml
oidc:
  groups_jsonpath: $.user_authorization[?@.resource_id=='<id>'].permissions[*].name
```